**Q: I run finance, and I'd love for Claude to help my team with our billing system. My worry is that once it's connected, anyone in the company could ask Claude Tag to use it. Is that how it goes?**

Not if the billing system is connected to your private finance channel alone. Claude Tag lets a tool be connected to one private channel, and then only that channel's members can have Claude use it. Claude is also limited to what the account created for it is allowed to do, and that account is kept to the least access the work needs. One caution applies inside the channel: whatever Claude's account can read in the billing system is available to every finance channel member through Claude.